**Settings helpers (Zoom Video SDK for Linux)**

The settings helpers are three objects that configure audio, video and share settings. As laid out in the singleton-hierarchy guide of the partner-built Zoom plugin (anthropics/knowledge-work-plugins), `getAudioSettingHelper()` returns `IZoomVideoSDKAudioSettingHelper`, which has `setMicVolume()` and `setSpeakerVolume()`; `getVideoSettingHelper()` returns `IZoomVideoSDKVideoSettingHelper`, shown calling `setOriginalSizeMode(true)`; and `getShareSettingHelper()` returns `IZoomVideoSDKShareSettingHelper`.

```cpp
IZoomVideoSDKAudioSettingHelper* audioSettings = video_sdk_obj->getAudioSettingHelper();
audioSettings->setMicVolume(volume);
audioSettings->setSpeakerVolume(volume);

IZoomVideoSDKVideoSettingHelper* videoSettings = video_sdk_obj->getVideoSettingHelper();
videoSettings->setOriginalSizeMode(true);

IZoomVideoSDKShareSettingHelper* shareSettings = video_sdk_obj->getShareSettingHelper();
```